A newsroom's publishing assistant freezes on screen whenever it pushes the site to staging, because the developer calls the slow function right inside the loop that reads updates.

Async tools in Claude Managed Agents (beta) suit this: in a session with them turned on, the client runs the custom tool in the background and continues. The `agent.custom_tool_use` event carries the call's `name`, `id` and `input`, which is enough to start a thread. In the Python SDK, with `stream` from `client.beta.sessions.events.stream(session_id)` and `deploy(call_id, tool_input)` as the newsroom's own function that runs the job and sends a `user.custom_tool_result`:

```python
import threading

for event in stream:
    match event.type:
        case "agent.custom_tool_use" if event.name == "deploy":
            threading.Thread(target=deploy, args=(event.id, event.input)).start()
            client.beta.sessions.events.send(
                session_id,
                events=[{"type": "user.message", "content": [{"type": "text", "text": "Draft the release note."}]}],
            )
```

The loop keeps reading afterwards. It skips permission checks, so it fits only tools on `always_allow`.